A Claude Platform (Claude Console) organization cannot look up which RBAC Roles grant a Connector through the API, and neither can an organization with HIPAA readiness turned on. That lookup is the List Connector RBAC Roles endpoint, which belongs to the Connectors API. Access to the Connectors API, currently in beta, is limited to organizations on Claude Enterprise.